Appending `{"role": "system", "content": ...}` to `messages` is the preferred way to switch modes or inject state midway through a Claude API conversation. Two benefits set it above rewriting the top-level `system` parameter. The cached prefix, meaning the earlier part of the request stored by prompt caching, stays intact because nothing in it is edited. The new instruction also carries operator authority. This technique, known as a mid-conversation system message, requires a model that supports it; an unsupported model answers with a 400 error.